**Someone edits a Claude Code skill and the agent gets worse. How do we stop that from merging unnoticed, and who signs off?**

Gate configuration changes on eval results. Evals are real tasks written as a prompt plus checks, and Claude Academy's AI-native SDLC playbook has them run in CI when CLAUDE.md, skills, or hooks change. A skill change that drops the pass rate then gets reviewed before it merges. Three governance measures support this. The pass-rate threshold is enforced as a merge check. Runs are logged, which lets you compare results over time. Approval belongs to the team that owns the configuration change.